**Decision Guide: How LG CNS Chose a Model for Enterprise Migration**

LG CNS, the IT services arm of LG Group, tested multiple models before building its modernization work on Claude Code. Its process can be read as four questions.

**1. Does the model finish the job?** LG CNS treated public benchmarks as a reference point only. Task completion was the criterion that counted most. The team examined planning capability, to-do sequencing and tool-calling behavior, and it watched what a model did after an error: whether it found an alternative path or stalled.

**2. Does it grasp intent as well as instructions?** Hyosup Bae, Director and Head of Build Center at LG CNS, said that other models executed given tasks reasonably well, but that "Claude often interpreted what was not explicitly stated and proposed outputs that were more closely aligned with the underlying objective of the problem." The gap was clearest in architecture design for large projects.

**3. Can it run inside the customer's existing security setup?** LG CNS reaches Claude through Amazon Bedrock, so Claude runs within the AWS security configurations that its enterprise customers already have in place. Bae said that for clients in regulated industries such as financial services, the conversation shifts from "Can we trust this model?" to "How can we use a technology that is already within our security boundary?"

**4. Which model carries the core work?** According to Anthropic's case study, the team relied on Claude Opus 4.6 for architecture design, legacy analysis, complex code generation and multi-step workflow execution.